The 3-statement-model skill in Anthropic's anthropics/financial-services repository gives Claude four scenario audit checks for a model with Base, Upside and Downside cases. The scenario toggle must switch all statements. The balance sheet must balance in all scenarios. Cash must tie out. Finally, the hierarchy Upside > Base > Downside must hold for net income, EBITDA, free cash flow (FCF) and margins.